Stage managers at a theater use a Go app to tell an agent what a finished cue sheet should look like and to approve its actions along the way. After the app moves to Go SDK v2 for API version `2026-10-21`, the functions that build those events are still found, but the calls no longer match their signatures.

Each call passes one argument too many. Go SDK v2 turned required fields with a single possible value into constants, and these Claude Managed Agents (beta) union constructors lost their `type_` argument as a result:

- `BetaManagedAgentsEventParamsOfUserToolConfirmation`
- `BetaManagedAgentsEventParamsOfUserDefineOutcome`
- `BetaManagedAgentsDeploymentInitialEventParamsOfUserDefineOutcome`

Keep the constructor, delete the value that was passed for `type_`, and leave the other arguments in place. The JSON that the SDK sends is the same. Constructors that took nothing besides `type_`, such as `BetaManagedAgentsEventParamsOfUserInterrupt`, were removed outright.